**Custom slash commands (Claude Agent SDK)**

Custom slash commands are predefined prompt templates that a user of a Claude Agent SDK agent triggers with shorthand syntax, for example `/budget-impact`. They work much like keyboard shortcuts: the user types the short form, and it expands into a full, well-crafted prompt. A slash command is syntactic sugar on the user's side. It adds no new capability to the agent, which simply receives the longer prompt that the command stands for.